**Q: What are my options for passing arguments to a tool with `mcpdo tools/call`? Can I give most of them as JSON and tack on one extra pair?**

Mixing isn't allowed: `tools/call` in `mcpdo`, the experimental MCP Inspector client, takes one argument style per call. There are four styles:

- `key:=value` positionals
- `--tool-arg key=value` pairs
- one inline JSON object
- `--tool-args-json`

```bash
mcpdo @my-server tools/call echo message:=hi
mcpdo @my-server tools/call echo --tool-arg message=hi
```

The styles differ in processing. An inline JSON object and `--tool-args-json` are sent verbatim, whereas `key:=value` and `--tool-arg` values are typed according to the tool's input schema. If you start with JSON, put the extra pair inside the JSON too.